A container port's platform team plans to replace the key that authenticates Anthropic's calls to its Claude screening service. The draft runbook swaps the old value for the new one in a single step.

That would reject legitimate traffic. The key is the signing secret for Inference hooks, the Claude Enterprise feature in which Anthropic asks the organization's AI security server to allow or deny requests. Rotation is an immediate cutover, yet requests signed with the previous secret can still arrive for about a minute afterward, along with anything already in flight.

The runbook should have the server hold both secrets during the switchover. For each request, it computes the expected HMAC-SHA256 value with each secret and accepts the request when a value in the `webhook-signature` header matches either one.